A finance controller and a marketing lead work in separate Slack channels and want very different things from the same assistant. Both also want it to carry out tasks in their tools, since advice alone would leave them doing the steps by hand.

Claude Tag, Anthropic's product that brings Claude into Slack as @Claude, lets teams shape how Claude works in each channel with skills and instructions. The finance channel can be set up one way and the marketing channel another.

Teams can also give Claude access to tools and data, so that it takes action on their behalf and posts the results. Claude can share its work in the format the team needs, right in the thread, so the controller and the marketing lead each read the outcome where they asked for it.